**Edit connection… in Claude Desktop**

**Edit connection…** is an option that can appear when you open an SSH connection's settings in Claude Desktop. To get there, open the environment selector, hover over the connection listed under **SSH** or **Other machines**, and click the gear icon. Select **Edit connection…** if you see it. The settings hold the **SSH host**, **SSH port** and **SSH key (optional)** values, which you need when building an `ssh` command to test the connection in a terminal.